**Short, practical lessons for scientists**

A life scientist with only a few free minutes can still finish a full lesson, because none runs shorter than 2 minutes or longer than 7. Practice dominates the format: the majority of lessons are exercises that the learner performs directly in Claude. This is how Claude Academy structures AI Fluency for Scientists (beta), its course for working scientists in the life sciences.